**Q: I'm willing to scrap our summarize-and-keep-recent code. What replaces it without tripping Claude's thinking check?**

Two designs can replace a client-side keep-tail or background compaction scheme. The check is preserved thinking: on models such as Claude Sonnet 5.5, a replayed `thinking` block is valid only if the conversation before it is unchanged. The first design is server-side compaction or context editing, where your product can use them. The check compares the conversation as you sent it, so the API's own threshold compaction and context editing never count as edits. The second is simple compaction: send the summary plus the new turn and replay nothing older, which leaves no earlier thinking block to fail.